**When score wobble is larger than the stopping threshold**

Rerunning an unchanged Claude app on the same eval rarely gives an identical score. If the cutoff for "no more progress" is smaller than that wobble, chance alone decides whether a round looks like a gain or a flat result, and the stop signal cannot be trusted. For this reason the variation is measured first, ahead of any iteration, and the cutoff is placed above it. In `/claude-api hillclimb`, the measured variation is the noise floor and the cutoff is delta, the plateau threshold.